A week after replacing a leaked credential, the platform team at a recipe app hits an unrelated deployment bug. Their habit is to roll back to the last release that worked, which dates from before the leak.

On a Helm install of a Claude Enterprise MCP tunnel where the team stores the connect token itself, that rollback is ruled out. The value `tunnel.connectTokenSecret` names the Kubernetes Secret containing the connect token. Once it has been switched to a new Secret, the old name must not be set again, and the release must not go back to any revision that names it. The reason is that the old Secret is the one holding the leaked token. Before any rollback, the team looks at which Secret name the target revision sets and rejects revisions that carry the old one.